A finance controller scans a chart of AI usage looking for a bar labeled with her department and finds none. The chart comes from Anthropic's May 2026 study of Claude Cowork sessions, and the gap comes from its taxonomy, which had no standalone categories for finance, marketing or HR. Anthropic said those functions are best represented by "business process and operations," the category covering tasks like reconciling spreadsheets, building onboarding checklists and pulling scattered updates into one report. That category reached 33.4% of sampled sessions, and Anthropic said the missing standalone categories are likely part of why it occupied a third of all usage. The controller should look there for work like hers, while recognizing that the study cannot split out how much of the third was finance.